A designed binder may need a His or Strep tag, an Fc, an albumin-binding domain or PEG attached at one end, and sometimes neither end is suitable. The qualifying end must be exposed and lie at least 15–20 Å from the binder–target interface. If both termini fail, the options for producing the protein and extending its half-life change, so that outcome has to be stated openly. Claude receives this instruction from the developability checks of the Binder Gauntlet skill in anthropics/life-sciences.